`requirements_tracker.xlsx` has an ID starting with `claude_file_`, yet the Claude Compliance API's documented chat example lists it in `generated_files`, beside a CSV whose ID starts with `claude_gen_file_`. Both are downloaded from the content endpoint for `generated_files`, because that array is where the IDs came from. The same rule governs metadata requests for Claude Enterprise chat files. Deleting files that Claude gave a user is the sole case where the ID prefix matters; for downloads and metadata the IDs are opaque.